**Honest beginner question: isn't running an identical prompt several times in an eval just wasted money?**

It buys a tighter estimate. Model outputs vary from run to run, so a single run of a Claude-powered app on a prompt is one sample of its behavior. Repeating each prompt, known as reps, averages over that variation. Reps are most worthwhile when the eval set is small or when the budget has room, and the count should be a deliberate choice rather than a silent default in either direction.

The benefit has a boundary: reps tighten only the noise that they re-sample. Suppose the app first builds a generated artifact and the runner reuses that one build for all reps. The build's variance is then untouched, however many reps you add.